Olga, a QA engineer at a travel-booking company, is comparing two versions of her agent's tool descriptions. She wants every run to start with the complete set of tools in view, with no lookup step that changes what the agent sees from turn to turn.

The Claude Agent SDK defers tool definitions by default through tool search, where the agent searches a catalog and loads only what it needs. Setting the `ENABLE_TOOL_SEARCH` environment variable to `false` turns tool search off, and all tool definitions are then loaded into context on every turn.

In TypeScript, Olga passes the value in the `env` option of `query()`:

```typescript
options: {
  env: { ...process.env, ENABLE_TOOL_SEARCH: "false" }
}
```

The cost grows with the tool count: 50 definitions can use 10-20K tokens, and tool selection accuracy degrades with more than 30-50 tools loaded at once.